**Q: Our SaaS charges a flat subscription and we absorb the Claude API costs ourselves. Should "register an OAuth app" be on my setup checklist?**

Leave it off. A product that calls Claude with your own organization's credentials doesn't need an OAuth app. An OAuth app belongs to Claude Platform OAuth, a beta service in which other people approve your product's requests using their own Claude account. Two features built on it are Signing in with Claude, which lets users sign up and log in with that account, and Linked billing, which lets a customer's Claude organization pay for the usage in your product. With your pricing model, you would need the app only if you later added a feature of that kind.